# Timeline: Before and After a Day of Visits with Appointment Booking for GoHighLevel

Appointment Booking for GoHighLevel, a MakeBox plugin in the Claude marketplace, has skills that suit different moments around a day of appointments. This timeline shows one possible order for three of them.

**The day before: viewing tomorrow.** A user asks to see their schedule. The `show-schedule` skill covers three ranges of the GoHighLevel calendar: today, tomorrow and this week. For every visit it shows the customer, the time and the status.

**The day before: chasing confirmations.** Next the user asks who confirmed. The `confirm-visits` skill checks which coming GoHighLevel appointments are confirmed and reads what customers answered. For the rest, it sends a short confirmation text, which goes out after approval.

**The day itself.** Asking "What is on my calendar?" again fits `show-schedule`, this time for today's visits.

**After the appointments: dealing with no-shows.** A no-show is a customer who missed their appointment. When the user asks about missed appointments or who did not come, `handle-no-shows` applies. It does three things:

1. It lists the GoHighLevel customers who missed their appointment.
2. It notes who came and who did not.
3. It writes a message to rebook those who missed.

The two customer messages in this sequence have different purposes. The text from `confirm-visits` concerns a visit that is still to come, while the message written by `handle-no-shows` aims to rebook one that was missed.